"Where do I upload the style guide so Claude remembers it?" asked Tomás, a developer at a translation agency. His app sends the same instructions and long style guide to the Claude API with every passage, and he went looking for a command that says "store this guide".

Prompt caching in the Claude API works differently. Tomás doesn't name what to store. He marks where caching stops by adding a `cache_control` field to one block of the request. The API caches everything from the start of the request up to and including that marked block, and this cached text is called the prefix. If he marks the style guide, the instructions that come before it are cached as well.

When a later request begins with exactly the same prefix, the API reads it from the cache instead of processing it as something new, at a fraction of the normal price.